**Q: Brand new to Claude and a little intimidated by the blank box. Any advice for my first week?**

Anthropic offers four tips for getting started with Claude:

1. **Start simple.** Straightforward questions let you get familiar with how Claude responds.
2. **Be specific.** Claude can assist you better the more specific your request is. "Suggest three vegetarian dinners that take under 30 minutes" gives it more to work with than "dinner ideas."
3. **Iterate.** Refine your prompt, meaning the message you send, or ask follow-up questions when the first answer isn't what you needed.
4. **Explore.** Try different types of tasks, from basic questions to using Claude as a collaboration partner on more involved projects.